**"Delete what Claude has learned about my writing" on a shared browser profile**

"Delete what Claude has learned about my writing" in Claude for Outlook treats shared browser profiles with some care. Data stored under another user's key stays in place. The Writing style and Instructions fields are an exception, because everyone on the profile shares them: both are changed for all of those users. The action also deletes data that was stored while the add-in had no per-user key, since that data may belong to the user who is deleting.